**What archive keeps in Claude Managed Agents**

Archive in Claude Managed Agents is not a removal. After you archive a session (a single run), an environment (a container template) or an agent (a reusable config), the platform keeps the record, the configuration and the event history. They stay available for audit, and anyone who wants the resource later can retrieve it by its ID. The resource is hidden from default list views once archived, so its absence from a list does not mean that it is gone.